**Why did it matter to GitLab that Claude comes as a family of models?**

GitLab's AI use cases span the whole process of building software, and the company wanted to match each one to a suitable model. Taylor McCaslin, Group Manager of Product, Data Science AI/ML at GitLab, put it this way in Anthropic's customer story: "Since we have AI-powered use cases across the entire software development lifecycle, we need an approach that enables us to choose the right model for the right use case. This makes the Claude model family approach a huge advantage for our team."